Claude Code cloud sessions run on cloud infrastructure instead of the user's machine, and each run of a Claude Code cloud scheduled task (formerly a routine) is one of them. The Compliance API does not capture these sessions. An exception exists for a cloud session that belongs to a project in the new projects experience: the remote session endpoints return sessions from that experience, and this coverage is in beta.